Designing wflow.com approval templates from scratch with guidance, and finishing with an Excel file of the paths, is one of four branches of a single Claude skill. The same skill covers reviewing, exporting, bulk-editing, creating and copying these templates, which are known as approval paths. All of this runs through the wflow MCP. The skill is `approval-paths`, part of the Wflow plugin in the Claude marketplace.